Four qualities describe good work with AI in Claude Academy's course for product people, designers and makers: the work is effective, efficient, ethical and safe. Speed and results are therefore only part of the standard, since ethics and safety belong to it as well. The course, "AI Fluency for builders", gives the name AI Fluency to working with AI in this way.